**Worked example: a bench scientist asks Claude for a freezer alarm**

Mara is a bench scientist who has never used an AI tool. She fits the audience of AI Fluency for Scientists, a beta course on Claude Academy for working life scientists in bench, computational or clinical roles, which requires no AI experience. She has reached the lesson "Find the limit."

She starts with the reading. Anthropic's science team had found earlier Claude models unreliable at circuit board layout. A newer model, given a short prompt for a speakerphone, produced the circuit drawing, the board layout, the case and the firmware, working in a circuit board company's design software. Anthropic has a commercial relationship with that company. The prototype that engineers built needed no circuit fixes to work, though it was not validated or certified.

Mara then picks a device for her own lab and sends the lesson's prompt to Claude:

```
Design a freezer alarm: a small device that reads a temperature probe in a −80 °C freezer and sounds an alarm if it rises above −70 °C. Give me the circuit diagram, parts list, case, and firmware.
```

The next step is a single follow-up based on what she knows can go wrong, so she asks in the same chat, "what happens in a power cut?" Afterward she goes through the four things she requested and marks what Claude finished and what is missing.

A colleague suggests ordering the parts and fitting the alarm to the lab's freezer. Mara declines on two grounds that the lesson states: an engineer has to check the design before anyone builds it, and the design should not be relied on to protect samples or equipment.